**Node.js cost-tracking script for the Claude Code status line**

The Node.js cost-tracking example writes the model name, estimated cost and duration to the status line, Claude Code's customizable bottom bar. It collects stdin chunks with `process.stdin.on('data', ...)` and calls `JSON.parse` in the `'end'` handler. Optional chaining with `|| 0` defaults the cost and duration to zero, and `cost.toFixed(2)` formats the amount.

```javascript
#!/usr/bin/env node
let input = '';
process.stdin.on('data', chunk => input += chunk);
process.stdin.on('end', () => {
    const data = JSON.parse(input);
    const model = data.model.display_name;
    const cost = data.cost?.total_cost_usd || 0;
    const durationMs = data.cost?.total_duration_ms || 0;

    const durationSec = Math.floor(durationMs / 1000);
    const mins = Math.floor(durationSec / 60);
    const secs = durationSec % 60;

    console.log(`[${model}] 💰 $${cost.toFixed(2)} | ⏱️ ${mins}m ${secs}s`);
});
```